**Endpoint URL: the only field in the first setup dialog box**

**Endpoint URL** is all that the **Set up endpoint** dialog box requests the first time it's opened with **Configure** in Claude Enterprise Inference hooks. It holds the address that receives verdict requests, and only `https://` URLs are accepted. Custom request headers and failure handling come in later steps. Before an endpoint is saved, the settings page warns that prompts aren't being inspected yet, and **Enforce verdicts** carries a **Requires endpoint** badge.